**Is there a second step to attach citations after the answer is generated?**

*In my old RAG (Retrieval-Augmented Generation) stack, a post-processing pass matched sentences to documents. Do I rebuild that for Claude?*

No matching pass is needed on the Messages API. Set `"citations": {"enabled": true}` on your `search_result` blocks, and Claude adds citations on its own wherever the answer uses their information. Delivery makes no difference: results placed in a user message and results returned from a tool call are cited the same way.

Three caveats apply. Citations are off by default, and all search results in a request must share the same setting. A prompt that asks for only JSON might produce few or no citations. In Managed Agents, `agent.message` events don't include citations.